**Always allow** is a choice that a Claude Enterprise user can select to let Claude load a skill supplied by a connector. It is available when skills from connectors are turned on. Anthropic saves the choice for that user along with the connector's ID and the skill's name and version. In an organization with a customer-managed encryption key (CMEK), the saved approval is encrypted with Anthropic's key and not with the organization's.